A plant manager wants to send the morning numbers to a regional director who has no login to the plant's database. He wonders whether the director will open the page and find empty boxes.

The Operations Command Center, the dashboard built by the morning-plant-pulse skill in Anthropic's Claude for Manufacturing plugin, is a static page. Each number is computed in code during the skill's run and written into the HTML. Opening the page triggers no read of the database.

Two things follow from that design. The page works for anyone it is shared with, so the director sees the same values the manager sees. And because no number is fetched at viewing time, the run's figures block covers every number on the page. The values are those of the run that published it.